**Questions and answers: who did what in Cox Communications' AI build**

The answers come from the Claude case study on Cox Communications and Accenture, dated June 29, 2026.

**What was agreed before building started?**
Cox and Accenture first fixed the operating model, meaning how execution would run between Cox's traditional IT teams and its new AI Center of Excellence. Katherine Mohrig, Accenture's lead on the Cox engagement, said that a high-level, directional hub-and-spoke was not the aim. The model had to be concrete to almost a task level across the AI product development life cycle.

**How were duties split?**
Accenture built the marketing and sales agents, plus the harnesses with context and data systems. Cox directed the work toward its highest-value priorities. Accenture also avoided a top-down program. It built on Cox's existing foundation, placed champions across the technology stacks and trained teams to train others.

**How much of the work was coding?**
Claude Code changed the pace of building. "Only about 25% of our time is spent on actual development," Mohrig said. "The majority of our effort is data enrichment, validation and cleansing, security gateways, and partnering with the business for testing and buy-in."

**Who else used Claude Code?**
Cox scaled to about 2,500 Claude Code users, and more than half of them worked outside engineering.

**Who chose how Claude is accessed?**
Matthew Shorts, who runs Cox's infrastructure organization, chose Amazon Bedrock because it extended Cox's existing footprint and fit its security and observability principles. Cox could apply the tooling and governance already used for its other models, on-prem open-weight models included. Shorts said that a strong runtime security requirement lets Cox see all calls in and out and potentially stop one that drifts from standards, whether off-brand or against data-protection rules.